A developer building a warehouse-scheduling agent keeps a reference table of the Claude Platform features her project uses. One column records HIPAA eligibility. She runs the agent's commands on her own machines and guesses that this might earn a different entry than running them in Anthropic's cloud.

The entry is "Not eligible." Self-hosted sandboxes in Claude Managed Agents, the beta feature that moves tool execution into infrastructure you control while Anthropic keeps running the agent, are not eligible for HIPAA.

The status is not specific to self-hosting. It applies to all Managed Agents sub-features, so she can put the same value in every Managed Agents row of her table. Switching the scheduling agent between Anthropic-managed cloud sandboxes and a `self_hosted` environment changes where its code runs and leaves HIPAA eligibility as it was.